Henrik administers the Zoom account of a regional sales company. A developer has asked him to get everything ready for a service that reads live meeting streams, and he wants a checklist before he opens the app settings.

The RTMS bot guide in the partner-built Zoom plugin, in Anthropic's anthropics/knowledge-work-plugins repository, lists the prerequisites for an RTMS (Real-Time Media Streams) bot:

- The Zoom app must have RTMS features enabled.
- The webhook endpoint must use HTTPS and be publicly accessible.
- The event subscriptions are `meeting.rtms_started` and `meeting.rtms_stopped`.
- The scopes are `meeting:read:admin` and `meeting:write:admin` (if triggering via API).
- The bot needs the RTMS SDK or a native WebSocket implementation.

Henrik should ask whether the developer will start RTMS through the API or manually from the Zoom client, since the scope entry carries that condition. The endpoint matters because Zoom sends the WebSocket URLs by webhook.